**What happens on `invalid_grant`?**

*First refresh attempt for a Linked billing customer returned `"error": "invalid_grant"`. What does the Python sample do with it?*

It stops refreshing that customer. Anthropic's sample for Linked billing, part of the Claude Platform OAuth beta, has already saved a record called `held` with `on_hold=True` before sending. On this error it keeps that hold and changes the reason:

```python
if error_body(response).get("error") == "invalid_grant":
    save_tokens(connection_id, replace(held, hold_reason="invalid_grant"))
    raise hold_error(connection_id, "The refresh returned invalid_grant.")
```

`error_body()` parses the JSON response, `save_tokens()` writes to your secret store, and `hold_error()` builds a `RefreshOnHoldError`. The saved reason lets you tell this case from a lost refresh later. Before relinking anyone, check whether the customer's organization is suspended or every customer failed at once.